**Credential rotation window for running Claude Desktop devices: is a day enough?**

*I've been budgeting 24 hours of overlap when rotating inference credentials via our bootstrap server. Still right?*

Only on older releases. For devices that are running, allow at least one re-check interval plus the relaunch window. With the defaults, that is `configRecheckIntervalMinutes` (10 minutes, how often the app checks the bootstrap server for a new response) plus `relaunchEnforcementHours` (24 hours, how long users can keep working before a restart is enforced), which comes to about a day. In Claude Desktop 20.12914.0 or later, the relaunch can also wait for unfinished work or a locked keychain, so keep the previous credential valid for about three days. Devices that are off need it until their next launch.